**`BetaRequestMCPServerURLDefinitionParam` in the Python SDK**

`BetaRequestMCPServerURLDefinitionParam`, imported from `anthropic.types.beta`, types a server entry for the Messages API's beta MCP connector, which calls remote Model Context Protocol servers. `BetaMessageParam` from the same module types the messages.

```python
from anthropic.types.beta import (
    BetaMessageParam,
    BetaRequestMCPServerURLDefinitionParam,
)

mcp_servers: list[BetaRequestMCPServerURLDefinitionParam] = [
    {
        "type": "url",
        "url": "https://example-server.modelcontextprotocol.io/sse",
        "name": "example-mcp",
        "authorization_token": "YOUR_TOKEN",
    },
]
messages: list[BetaMessageParam] = [
    {"role": "user", "content": "Which tools can you use?"},
]
```

Both lists can be reused when pinning tools under `mcp-client-2026-09-15` or `mcp-client-2026-11-21`: take the `mcp_tool_listing` block from a first response, and pass each tool's `name`, `description` and `input_schema` in the second request's toolset `tools`.